**Q: First time trying the research workflow in Claude Code. What do I type, and why might my confirmation screen look different from my friend's?**

Type `/deep-research` followed by the question you want investigated:

```text
/deep-research What changed in the Node.js permission model between v20 and v22?
```

Claude Code then asks whether to allow the workflow. Select **Yes** to continue. The exact prompt depends on your permission mode, so you and your friend can see different options if your modes differ.

`/deep-research` is Claude Code's bundled dynamic workflow, a script that runs many subagents in the background and returns a cited report. It requires the WebSearch tool, and on the Pro plan you first turn workflows on from the Dynamic workflows row in `/config`.